**Q: I pass the service account ID as the string argument to `Workspaces.List` and `Workspaces.Add`, so I do the same for `Workspaces.Remove` in the Anthropic Go SDK, correct?**

No, `Remove` differs. For the beta method `client.Beta.Organization.ServiceAccounts.Workspaces.Remove`, the positional string argument is the workspace ID. `List` and `Add` on that service are the ones whose positional argument is the service account ID. Both IDs are plain strings, so the compiler will not catch a swap.

```go
// params is an anthropic.BetaOrganizationServiceAccountWorkspaceRemoveParams
res, err := client.Beta.Organization.ServiceAccounts.Workspaces.Remove(ctx, workspaceID, params)
```

The call sends DELETE /v1/organizations/service_accounts/{service_account_id}/workspaces/{workspace_id} and returns `*anthropic.BetaOrganizationServiceAccountWorkspaceRemoveResponse` with an `error`. Its final argument is an `anthropic.BetaOrganizationServiceAccountWorkspaceRemoveParams` value.